**Which tools does the Foundry webinar cover? Just web search and MCP?**

No, it covers five. The webinar "Claude in Microsoft Foundry: Tool Integrations in Practice" deals with these tool integrations, all available for Claude in Microsoft Foundry hosted on Azure:

- tool search
- the MCP connector
- web search
- web fetch
- structured outputs

The session explains how each of them works on Claude in Microsoft Foundry and how to confirm that your own setup is correct. It also goes through the setup checks that get all five tools running correctly the first time.